A banker representing a niche testing business worries that anyone in its small industry could guess the seller from a draft summary, even with the name removed.

Step 3 of the teaser skill in the Investment Banking plugin, from Anthropic's anthropics/financial-services repository on GitHub, is an anonymization check meant to keep a teaser from inadvertently identifying the company. It bars the company name, brand names and product names. It replaces any specific city with a region such as "Southeast US" or "Midwest". Named customers and partners are excluded, and so are logos, screenshots and identifiable imagery. Two rules are conditional: the employee count is dropped if it is too distinctive, and revenue ranges replace exact figures if the sector is small. The banker's client is in a small sector, so the range rule applies to its revenue.